**`pause_turn`: meaning and handling**

Among the stop reasons of the Claude Messages API, `pause_turn` belongs to requests that use server tools, of which web search is one example. The API might return it for such a request, and it marks the response as paused. To carry on, make a follow-up request and include the paused response exactly as you received it. No editing or trimming is called for: the response goes back as-is.